**Q: My validation script spots a bad command. How do I make Claude Code stop it, and can I tell Claude why?**

Exit with code 2. In a Claude Code `PreToolUse` hook, which is a script run before a tool call, exit code 2 blocks execution, and the message the script writes to stderr is returned to Claude. That stderr text is where the explanation belongs. The example `db-reader` subagent's script runs these two lines when it finds a SQL write keyword:

```bash
echo "Blocked: Write operations not allowed. Use SELECT queries only." >&2
exit 2
```

The `>&2` redirect sends the message to stderr. For commands that pass your check, finish with `exit 0`, because exiting with code 0 does not block the call.